**Workspace 30-day retention: who needs it**

Workspace-level 30-day retention exists for Claude API organizations with a legacy zero data retention (Legacy ZDR) arrangement. Enabling it lets that workspace use Covered Models, the Claude models such as Claude Opus 5.6 that require 30-day retention unless the organization qualifies for zero data retention with them. The organization's remaining workspaces stay on Legacy ZDR. An organization with standard data retention doesn't need this step, since it meets the 30-day requirement already.